SEP-1730, titled "SDKs Tiering System", is a Standards Track proposal for the Model Context Protocol (MCP), created on 2025-10-29 by Inna Harper and Felix Weinberger. It defines three tiers of MCP SDK support and classifies SDKs by objective, measurable criteria for feature support, maintenance commitments and quality standards. The proposal has Final status and is preserved as a historical record of the design as accepted. Protocol changes made after finalization are not reflected in it, so the current MCP specification and its changelog hold the authoritative requirements.